A sole in-house counsel at a software company has just finished reading about a subpoena and asks herself what has to happen this week so nothing slips.

The "Immediate actions" checklist in the memo produced by the subpoena-triage skill (litigation-legal plugin, Anthropic's claude-for-legal repository) has six items. First is whether a legal hold has been issued; if not, run this with the subpoena's scope, replacing `[slug]` with the subpoena's identifier:

```
/legal-hold [slug] --issue
```

Next come whether outside counsel is engaged and who, the date of the meet-and-confer, and whether a matter has been created in the log. The template says the matter is usually created for anything above the smallest third-party documents subpoena. The fifth item, an insurance or cost-shifting analysis, applies if the burden is large. The last names who receives internal escalation.